Working with a sub account's managed Cisco and Polycom rooms in Zoom can involve creating, getting, listing, updating and deleting managed rooms, and doing each of those things for room templates as well. In the list of classic OAuth scopes in the Zoom plugin for Claude (anthropics/knowledge-work-plugins), one Conference Room Connector scope brings all of these APIs together for viewing and managing sub account rooms: `crc_rooms:master`.